An Instagram creator who wants to know what their audience struggles with can ask about pain points and get back a structured, segment-by-segment breakdown. The answer comes from real subscriber interactions instead of templates, and its precision grows the longer the account stays connected, according to Anthropic's case study. What makes this possible is a memory that gathers data from content performance, automation interactions and audience conversations, a feature of ChatPlace's Virale agent.